`AnthropicException` and `AnthropicServiceException` cover failed requests at two levels in the Anthropic Java SDK. Any failed request throws a subclass of `AnthropicException`; causes include a connection failure and an error response from the Claude API. For error responses, each exception extends `AnthropicServiceException`. All of these exceptions are unchecked.

```java
try {
    Message message = client.messages().create(params);
} catch (AnthropicServiceException e) {
    // The API returned an error response
} catch (AnthropicException e) {
    // Another failure, such as a connection failure
}
```